**Do memory stores survive a move to the Kubernetes chart, or is that something I give up?**

You keep them. Sandbox pods started by the `cma-sandboxes` Helm chart, Anthropic's way to run one pod per session for self-hosted Claude Managed Agents (beta), support memory stores. That support comes with the default sync settings, so check whether your agent counts on anything different.

What you do give up is custom tools, which these pods don't support. The process inside every sandbox pod is the `ant` CLI worker. Before migrating, list your agents' tools, and leave any agent that needs a custom tool off the chart.